**Tagging all calls from my app with a workspace id**

*Hi! Small console app, first time using Claude from C#. I have a workspace id starting with `wrkspc_` and I'd like it sent as the `anthropic-workspace-id` header. I'd rather not repeat it on each call. What does the setup look like, usings included?*

Set it once, when you construct the client. Add `using Anthropic.Core;`, build a `ClientOptions` whose `ExtraHeaders` dictionary holds the header, and hand that object to the `AnthropicClient` constructor:

```csharp
using System.Collections.Generic;
using Anthropic;
using Anthropic.Core;

AnthropicClient client = new(new ClientOptions
{
    ExtraHeaders = new Dictionary<string, string> { ["anthropic-workspace-id"] = "wrkspc_..." },
});
```

Replace `wrkspc_...` with your id. From then on, every Claude API request that this client sends, such as `client.Messages.Create(...)`, includes the header.